Rosalind writes simulation scripts for an ecology group. Quiz-style scores do not interest her, since she wants to know whether an AI model's code actually runs and produces correct results on scientific problems.

Of the four science benchmarks described in the Claude Academy course AI Fluency for Scientists (beta), SciCode is the one aimed at her concern. A benchmark is a standard test that every model takes in the same form, and SciCode tests writing research code. The model must write code to solve 80 research problems drawn from 16 fields. That code is then run against tests that scientists wrote.

When Rosalind reads model results, SciCode is the number to look for on coding. Like any benchmark score, it only tells her about what SciCode tests.